Three thousand greeting card verses came back from Claude, and the stationery company's developer has to attach each one to the right card design. Her first attempt slipped the design number into every prompt, asked Claude to repeat it, and parsed it out of the reply.

Claude's Message Batches API already carries an identifier for this. Every request in a batch has a `custom_id`, set by the developer alongside `params`. Every result carries the same value as `result.custom_id`, which tells the code which request that result belongs to.

She can set `custom_id: "card-2041"` on the request and drop the instruction from the prompt. In TypeScript:

```typescript
for await (const result of await client.messages.batches.results(
  messageBatch.id,
)) {
  console.log(result.custom_id, result.result.type); // "card-2041" ...
}
```

The identifier is present on succeeded, errored, canceled and expired results, so it also works when there is no reply text to parse.